A startup's landing-page generator has Claude produce a web page over a multi-turn conversation. Reviewers of the eval want to see which turn produced which page, and so far the developer has been pasting file paths into a spreadsheet.

In the Claude API eval hill-climbing workflow, each case's conversation is saved as a trace, a JSON list of turns in `traces/<id>_rep<k>.json`. An output artifact belongs on the trace turn that produced it, in that turn's `attachments` list:

```json
{"role":"assistant","content":"...","attachments":[{"kind":"html","ref":"v2/out/case_3.html"}]}
```

The full report viewer renders the page below that turn in the Transcripts tab. This differs from input artifacts, which go on the `results.jsonl` row and render above the first user turn. The runner writes the HTML file under the variant directory, and `ref` gives its path relative to the flow root. Rendering needs the full viewer; the lite report only links the trace file.